Only two kinds of account can make use of the reasoning content that a Claude Haiku 5.5 response returned: the account that generated it, and an account linked to the generating one. An unrelated account falls outside that boundary. The content in question is the model's `thinking` blocks, which an application may send back with later turns of a conversation, and the rule is a behavior change from Claude Haiku 4.5.